**How to install ToolUniverse in the Claude Desktop App**

The ToolUniverse integration, also called the ToolUniverse MCP, gives Claude access to a library of 600+ vetted scientific tools. MCP is the Model Context Protocol, an open standard for connecting tools to Claude. The integration ships as a desktop extension for the Claude Desktop App and depends on Claude's ability to use local connectors via a desktop extension, so the desktop app is the first thing you need.

To install it as an individual Claude user:

1. Download the Claude Desktop App.
2. Inside the app, go to Settings > Extensions.
3. Click "Browse extensions".
4. Click "ToolUniverse".
5. Click "Install".

Members of a Team or Enterprise organization follow the same five steps. If their organization restricts extensions with the Desktop Extension Allowlist, an Organization Owner has to add ToolUniverse for the team before they do so.

Claude Code users take another route. They set up ToolUniverse by following the ToolUniverse guide for Claude Code. For the technical details of the integration, consult ToolUniverse's MCP Server Documentation.

Every ToolUniverse feature is free to access, because the project is open source under the Apache License 2.0, and anyone who wants to read the source code can find it on GitHub. The scientific databases and services that ToolUniverse reaches belong to third parties. ToolUniverse acts solely as an integration platform and bears no responsibility for their accuracy, completeness or continued availability.